**Describing what a Python MCP tool returns**

Clients of a Model Context Protocol (MCP) server learn what shape of data to expect from a tool's output schema, where each description explains one field. The Python weather example supplies this by giving every field a type and a short explanation in a pydantic `BaseModel` subclass:

```python
from pydantic import BaseModel, Field

class Alert(BaseModel):
    event: str = Field(description="The kind of weather event")
    severity: str = Field(description="How severe the event is")

class Alerts(BaseModel):
    alerts: list[Alert] = Field(description="Active alerts, empty if there are none")
```

Only two of the five `Alert` fields appear above. The Python MCP SDK turns `Alerts` into a tool's output schema.